**A conversation about reusing one bucket for EFS**

Two engineers are configuring an Enterprise Frontier Safeguards (EFS, beta) workspace on Claude Platform. Their Amazon S3 bucket already receives Sealed Safety Data, the encrypted prompts, responses, and model reasoning.

**Priya:** **Safety Case and Transcript storage** says **Not copied to your storage**. Is something broken?

**Tomás:** No. That value means Anthropic doesn't copy Transcripts or Safety Cases to our storage. On Claude Platform the setting is optional. If we were on Claude Platform on AWS or Claude Models on Google Cloud (Anthropic managed), EFS would require it.

**Priya:** Do we need a second bucket to turn it on?

**Tomás:** Not necessarily. We can pick the bucket that's under **Sealed Safety Data storage**, provided that S3 bucket can receive Transcripts and Safety Cases. We could have done it at first save, and we can still do it now. With Google Cloud Storage the condition is different: the Data retention page has to show that setting.

**Priya:** I only want the Safety Cases there.

**Tomás:** They come as a pair. Transcripts and Safety Cases go to the same bucket, and there's no way to choose just one.

**Priya:** And Transcripts are what, exactly?

**Tomás:** Copies of prompts and responses, written so our team can read them. They might include requests that never turn into a Safety Case. So before we select the bucket, we should plan who can read it.